**`org_domain_add_initiated` in Claude Enterprise audit logs**

`org_domain_add_initiated` records that domain capture was initiated for a Claude Enterprise organization. No event info fields are listed for it, and its entity type is n/a, meaning no affected entity such as an account or invite is associated with it. The event was added on 2024-09-04. Verification of domain capture is a separate event, `org_domain_verified`. Audit logs, where both events appear, are available for Enterprise organizations only.